Before her team adopts a new add-on for locking study plans, a product analytics lead wants to know exactly which parts it contains and what each one is.

The Claude marketplace listing for MethodSeal, a plugin for pre-registering and hash-sealing a methodology, names two included items. The first is "experiment", described as a hashed/sealed experiment workflow framework. The second is a PreToolUse hook, which the listing explains as something that runs before a tool call.

That timing matches the plugin's stated behavior. According to the listing, a pre-tool-use hook blocks any edit to the frozen files unless the change is logged in the open first. She can therefore tell her team that MethodSeal includes a workflow framework named "experiment" and a PreToolUse hook that runs ahead of tool calls.